The longest function in a model-railway control app is a loop that reads Claude's tool requests, forwards them to a Model Context Protocol (MCP) server, and sends results back. The Anthropic Python SDK can take over that job. Its beta tool runner handles tool execution automatically, and the helper `async_mcp_tool` converts each MCP tool into a Claude API tool.

Given `mcp_client`, an initialized MCP `ClientSession`, the async code is:

```python
from anthropic.lib.tools.mcp import async_mcp_tool

client = AsyncAnthropic()

tools_result = await mcp_client.list_tools()
runner = client.beta.messages.tool_runner(
    model="claude-opus-5-6",
    max_tokens=1024,
    messages=[
        {"role": "user", "content": "Which trains are on the layout?"},
    ],
    tools=[async_mcp_tool(tool, mcp_client) for tool in tools_result.tools],
)

final_message = await runner.until_done()
print(final_message)
```

`await runner.until_done()` returns the final message. The helper ships in the SDK's `mcp` extra, installed with `pip install "anthropic[mcp]"`, which requires Python 3.10 or later.